When an agent session ends in less than 30 seconds, labeled `agent-complete` but with no commits, five checks apply in a fixed order. The first is the runtime's `AWS_REGION`, visible through `make get-runtime`. Next comes the GitHub token, which must exist in Secrets Manager in the correct region. Third, `PROJECT_ROOT=/app` has to be set for prompts to be found. Fourth, a stale `agent_state.json` on EFS may need manual deletion. Last is the CloudWatch log group `/aws/bedrock-agentcore/runtimes/<RUNTIME_ID>-DEFAULT`, named with the AgentCore runtime ID. This sequence is the debugging tip in LEARNINGS.md of Anthropic's archived riv2025-long-horizon-coding-agent-demo.